Two benefits follow when Claude Fable 5.1 can request part of a picture and receive it cut out and magnified. First, the model gets a deeper look at particular details, such as a single cluttered corner of a dense chart. Second, test-time compute (computation used while answering) scales with image tokens. The tool that provides this is an image-cropping tool, and it should enlarge the selected region as well as crop it.